The Docker Compose database swap for self-hosted Claude Managed Agents is a pair of commands sent to the `postgres` service. The first renames the current database with an `_upgraded` suffix and gives its name to the restored one:

```bash
docker compose exec -T postgres sh -c 'psql -U "$POSTGRES_USER" -d postgres \
    -c "ALTER DATABASE $POSTGRES_DB RENAME TO ${POSTGRES_DB}_upgraded" \
    -c "ALTER DATABASE ${POSTGRES_DB}_restored RENAME TO $POSTGRES_DB"'
```

The second rebuilds the statistics that PostgreSQL uses to plan queries:

```bash
docker compose exec -T postgres sh -c 'psql -U "$POSTGRES_USER" -d "$POSTGRES_DB" -c ANALYZE'
```

Leave both variables as written, since the container sets them.